**Troubleshooting the Claude Compliance API: errors and mismatched expectations**

**Every endpoint returns 400 `invalid_request_error`.** Inspect the `anthropic-version` header. An empty value produces this error on all Compliance API endpoints, and so does a version that is not available. Set the header to an available version such as `2026-10-21`.

**The key from our cost dashboard doesn't work here.** The analytics APIs and the Compliance API use different keys and are provisioned separately. A key for the Claude Enterprise Analytics API or the Claude Code Analytics API is therefore not your Compliance API credential.

**We expected usage and cost totals but got individual records.** The two API families answer different questions. Per-event records for security, legal, and compliance teams are what the Compliance API returns. Aggregated usage and cost figures, meant for IT, FinOps, and platform teams, come from the two analytics APIs.

**We capture Claude Code prompts through OpenTelemetry and aren't sure that is the intended route.** OpenTelemetry logging is able to capture prompts and responses. For retrieving the content of Cowork and Claude Code sessions, however, Anthropic's recommendation is the Compliance API.

**Activity events name a user, but we need roles and settings too.** Claude Enterprise organizations can get this context from the same API. It lists linked organizations, members, roles, and directory groups, and it reports each organization's effective settings, meaning the settings in force there. It can also get changes on the Security posture page into a SIEM (security information and event management system) or another security tool.